When an agent attempts one more dynamic workflow run in a Claude Managed Agents (beta) session that is at its open-run limit (10 by default, idle runs included), three things follow. The agent's tool call receives an error, no run comes into existence, and your client is told through an event. That event has no run to point to, so its `workflow_run_id` is `null`. It is a `workflow_run.error`, and its `error.type` is `"max_workflow_runs_error"`.